**When a `settings.read` hook fires in a Claude Code mod**

A `settings.read` hook, the event handler a Claude Code mod registers for settings reads, has two kinds of trigger. The first is a mod calling `$.settings.read`. The second is Claude Code itself reading settings: the hook first runs as Claude Code merges the session's settings, after the session's mods have loaded, and it runs again when settings or loaded plugins change. That second trigger needs Claude Code v2.1.304 or later. On a Team or Enterprise login or a managed machine, the built-in guard can skip the hook in a mod you install or load with `--plugin-dir`.